Skipped and superficial checks become rare at `low` effort once Claude Sonnet 5.5 is told what to run before it calls a code change done. The acceptable checks are the project's tests, its type-checker, its build, or the changed command itself. The trade-off is small, since cost per task rises only slightly and task quality shows no measurable change. The instruction goes in the system prompt as a verification paragraph.